**Worked example: fitting Claude in Chrome use cases into half an hour**

Priya has 30 minutes free and wants to try some of the Claude in Chrome use cases on Claude Academy. Each entry shows a time in minutes, so she can plan with the listed figures. Four tasks interest her.

She makes sales calls and records them in a CRM, a customer relationship management system. Claude in Chrome can log those calls, and the entry "Log sales calls to your CRM" is tagged Sales and listed at 10 minutes.

Her week is full of meetings. Claude in Chrome can be used to prepare and plan from a person's calendar, which is the subject of the 10-minute entry "Prepare and plan from your calendar".

She also collects numbers from analytics dashboards. "Pull metrics from analytics dashboards", tagged Product, covers having Claude in Chrome do that, and it is another 10-minute entry.

The last task is her promotional email, which Claude in Chrome can clean up. "Clean up promotional emails" is the longest of her four choices, at 15 minutes.

All four together come to 45 listed minutes, which is 15 more than she has. The three 10-minute entries add up to exactly 30, so one plan is to take the CRM, calendar, and dashboard use cases now and leave the email cleanup for later. Another plan pairs the 15-minute email cleanup with any one 10-minute entry, for a total of 25.